A city transit agency's C# app calls Claude from a dozen places: route questions, delay notices, lost-property replies. All of those calls have to carry the same workspace header, and the developer would rather not touch a dozen call sites.

The Anthropic C# SDK lets the header be set once, when the client is built. `ClientOptions` has an `ExtraHeaders` property that is given a `Dictionary<string, string>` mapping header names to values, and the client sends those headers on every Claude API request it makes.

```csharp
using System.Collections.Generic;
using Anthropic;
using Anthropic.Core;
using Anthropic.Models.Messages;

AnthropicClient client = new(new ClientOptions
{
    ExtraHeaders = new Dictionary<string, string> { ["anthropic-workspace-id"] = "wrkspc_..." },
});

var message = await client.Messages.Create(new MessageCreateParams
{
    Model = "claude-opus-5-6",
    MaxTokens = 1024,
    Messages = [new UserMessageParam { Content = "Draft a delay notice for route 12." }],
});
```

The options object goes into the constructor, since `new AnthropicClient { ExtraHeaders = ... }` does not compile.